Some campaign content cannot go out until another piece is ready: a landing page, for instance, must be live before paid ads launch. Such dependencies, along with milestones and deadlines, belong in the content calendar that Anthropic's Marketing plugin includes in a campaign brief. Its table has five columns, named Week, Content Piece, Channel, Owner/Notes, and Status. Short campaigns are scheduled day by day and others week by week, as specified in the campaign-plan skill.